**Comparison: 10K Advisors, Accelerize360, Accion Labs and A.Team**

Four firms in the Select tier of the Claude Marketplace service partners directory on claude.com introduce themselves in two different ways. Two name the platforms they consult on, and two describe a kind of work instead.

**Defined by platform**

10K Advisors and Accelerize360 Inc are both Salesforce consultancies, but they pair Salesforce with different products. At 10K the pairing is Claude and Salesforce. The firm was founded in 2016, cites a decade of enterprise delivery, and says its role is helping companies move AI from promise into production.

Accelerize360 pairs Salesforce with Snowflake. Its listing is built around data and customers: it helps businesses harness trusted data and strengthen their customer relationships. The range of work starts with data innovation and customer segmentation and extends to AI agents built on reliable data.

**Defined by kind of work**

Accion Labs calls itself an "AI-led Innovation Engineering company." Its clients are enterprises that need to build, modernize and operate software and digital platforms, and it says it does this by combining AI, data, cloud, automation and digital engineering.

A.Team describes what it builds, which it calls intelligence systems. According to A.Team, these systems embed into a customer's existing workflows, learn from the customer's decisions and get smarter with every business cycle.

**Where they differ**

A company looking for Salesforce experience has two listings to read, with Claude named in 10K's and Snowflake in Accelerize360's. Accion Labs covers building, modernizing and operating platforms, while A.Team concentrates on systems placed inside workflows that already exist.